**Can the Claude API shrink a long conversation by itself, without me making a separate call?**

Yes. The beta feature you want on Claude Platform is threshold compaction, the automatic kind of compaction. Compaction means replacing older conversation content with a summary. With the threshold variety, you put a token threshold on the ordinary requests that you already send. Once the conversation reaches that threshold, the API summarizes the older context partway through the request and carries on with the response. You don't pick the moment or send a dedicated summarization request, because the token count is what sets the summary off.